**A deleted page that is live again**

A developer at a marketing company keeps an internal inventory of the artifacts that colleagues have published from Claude. Her script marks an item as gone when it sees a deletion event, yet one item marked gone is available again. The script is missing an event from the Compliance API feed, `GET /v1/compliance/activities`.

The activity type `claude_published_artifact_restored` means that Anthropic unpublished a published artifact and later made it available again. It reverses any `claude_published_artifact_deleted` activity recorded for that artifact. She can request both types together:

```
GET /v1/compliance/activities?activity_types[]=claude_published_artifact_deleted&activity_types[]=claude_published_artifact_restored
```

The restored record identifies the item through `claude_published_artifact_id`, which lets her flip its status back to live. This type covers restorations by Anthropic of artifacts that Anthropic itself had unpublished.